**One byte value with two unrelated jobs**

The value `0x01` turns up in two places when verifying the beta transparency log for Access Transparency on the Claude Platform, and they are easy to confuse. As the first byte of a leaf entry (the bytes stored for one event), it names a schema version, with `0x02` as the other version. As the first byte fed to SHA-256, it marks an interior Merkle node: `SHA-256(0x01 || left || right)`. A version `0x01` entry therefore still takes a separate `0x00` ahead of it, giving `SHA-256(0x00 || entry)`. Both hash formulas come from RFC 6962.